**Reading stop reasons alongside the task budget countdown**

A `stop_reason` closes one Claude API response, but it does not necessarily close the task budget's accounting. With task budgets (beta, header `task-budgets-2026-03-13`, supported on models including `claude-opus-5-6`), an advisory token allowance covers an agentic turn: all the work answering one user message. Anthropic's repository audit, configured with `task_budget: {type: "tokens", total: 100000}`, shows one such turn spread over three requests.

**First stop: `stop_reason: "tool_use"`.** The request carried only the user message. Claude thought, then emitted a `bash` `tool_use` block. Thinking and call together were 5,000 generated tokens, taking the countdown to about 95,000.

**Between stops.** The client resent the history with a tool result appended. A message containing `tool_result` blocks continues the turn, so no fresh budget began. This second request sent around 7,800 input tokens, was charged 6,800, ended in another tool call, and left about 88,200.

**Last stop: `stop_reason: "end_turn"`.** The third request again repeated the history and appended grep output. Its payload was near 13,000 tokens, well above the 7,200 deducted: 1,200 for the grep result and 6,000 for the findings report. Closing text is charged exactly as thinking and tool calls are, and `remaining` finished near 81,000.

**What a log of these requests cannot show.** The three payloads total about 20,820 input tokens, whereas the budget fell by 19,000, so the transmitted sum is not the spend. Prompt-cached input on requests 2 and 3 was larger still. The countdown values are seen only by the model and do not appear in API responses.

A third stop reason, `"max_tokens"`, signals the enforced output limit on an individual request; the task budget itself is a soft hint.